A car-wash loyalty program runs on Java, and Beatriz has been hand-building HTTP calls to get promotional text from Claude. She would rather declare a library in her build. The Anthropic Java SDK is published on Maven Central under the group `com.anthropic` and the artifact `anthropic-java`. In Gradle's `build.gradle.kts`, she adds the repository and the dependency:

```kotlin
repositories {
    mavenCentral()
}

dependencies {
    implementation("com.anthropic:anthropic-java:3.27.0")
}
```

If the project used Maven, the same coordinates would go in the `<dependencies>` element of `pom.xml`:

```xml
<dependency>
  <groupId>com.anthropic</groupId>
  <artifactId>anthropic-java</artifactId>
  <version>3.27.0</version>
</dependency>
```

The number 3.27.0 is the version shown in the Claude API quickstart and is not necessarily the latest one. Before pinning it, Beatriz checks the `com.anthropic:anthropic-java` listing on Maven Central, which gives the current version of the SDK.